**So when I build a plugin with create-cowork-plugin, Claude is supposed to ask me up front whether I want those `~~` tool placeholders, isn't it?**

No. Anthropic's create-cowork-plugin skill tells Claude not to use or ask about the pattern by default. The `~~` placeholders, which stand for a tool category rather than a named product, should be introduced only if you explicitly say that people outside your organization will use the plugin. If it seems that you want to distribute your Claude Cowork plugin externally, Claude may mention the option. The skill says, however, not to ask about it proactively with AskUserQuestion, which it otherwise has Claude use for putting questions to the user.